`POST /api/v1/monitor/{id}/mute` and `POST /api/v1/monitor/{id}/unmute` are legacy Datadog endpoints. According to the datadog-api skill in Anthropic's claude-tag-plugins repository, they were removed from the API reference but still respond. Their bodies, mute first:

```
{"scope":"host:foo","end":<unix_s>}
{"scope":"...","all_scopes":false}
```

The skill prefers a v2 downtime with `monitor_identifier.monitor_id` for muting, and cancelling that downtime for unmuting.